To display a company logo next to the organization announcement in Claude Desktop, an administrator of a third-party (3P) deployment encodes the image, which must be a PNG, as a base64 `data:` URI and pastes it into the configuration. The setting that holds it is `deploymentLogo`, which version v5.11492.0 introduced on 2026-11-12. Every device should have the update first, and the key goes into a device profile only after that.